A junior lawyer newly arrived in a corporate legal department assumes that the files in the dispute folder are ordinary business records, safe to summarize. The `/chronology` skill in Anthropic's claude-for-legal repository starts from a different premise. It explains that chronology work pulls from documents, and that documents are often privileged. It lists four kinds of protection: attorney-client, work product, common interest and joint defense.

According to the skill, in-house matter files are often privileged by default. It also says that eDiscovery productions often contain privileged or unreviewed material, especially rolling productions and common-interest productions. For that reason, the skill has Claude ask the lawyer how the sources were privilege-screened before it extracts any events from them.